**Data retention for the browser use tool**

The browser use tool (`browser_toolset_20260801`) on the Claude API splits data between two places. The browser session, downloads, and uploaded files stay in the developer's environment. Screenshots, page text, and tab state that the application returns become part of the API request content, which follows the standard retention policy, or the organization's zero data retention (ZDR) arrangement if one exists. The tool is ZDR eligible, with restrictions applying to the models Anthropic designates as Covered Models.